A data analyst typed "fix the report script," got back the wrong change, and reached for the settings to make the assistant work harder.

Lydia Hallie of the Claude Code team advises looking elsewhere first. In her July 7, 2026 article, she writes that when Claude gets something wrong, the first instinct shouldn't be to adjust a knob but to examine the context provided. Her questions are whether the prompt is too vague, whether Claude is connected to the right tools, and whether it is equipped with the right skills.

She also points to a warning sign: raising the effort level, which controls how much work Claude does, on a task that shouldn't need it. The fix is then often upstream, in the context, in the CLAUDE.md file that Claude Code sends with each request, or in how the task is scoped. The analyst's prompt is the first thing to sharpen.